# Always allow, Always ask, or Blocked: choosing a limit for a Microsoft 365 connector tool

Organizations on Claude's Team and Enterprise plans can set one limit per Microsoft 365 connector tool, and it applies to everyone in the organization.

**Where the setting is.** Open **Organization settings > Connectors**, use the menu in the **Microsoft 365** row to select **See details**, and open **Tools** or **Configuration** if you see tabs. Look for **Tool permission restrictions** or **Tool permissions**. An empty list means you need to connect your own Microsoft account first. Each tool's row has buttons whose names appear when you hover over them.

**Choose Always allow when members should decide.** They can pick how Claude uses the tool, as far as your other settings and Anthropic's limits permit, and in **Auto** Claude can use the tool without asking. Earlier member choices matter here: for someone who had already selected **Always allow** for that tool, Claude can stop asking right away.

**Choose Always ask when Claude should check with the member.** Within a conversation, Claude asks at least the first time it uses the tool, and members lose the option of **Always allow** for it. This setting was previously called **Needs approval**.

**Choose Blocked when nobody should have the tool.** Claude then can't use it through this connector for any member.

**Consider scheduled tasks separately.** **Always ask** isn't the setting for shutting them out. A scheduled task in the cloud may wait for approval, or it may finish without the tool. If the goal is to keep scheduled tasks from using a tool, select **Blocked**.